A law clerk has been told to pull the most important events and their document references from a timeline she has never seen, and she wants a map of the file first.

The working chronology template in the chronology skill of the litigation-legal plugin, from Anthropic's claude-for-legal repository, has five parts below its header. The Timeline table comes first:

```markdown
| Date | Event | Tag | 🔒 | Sources |
```

Tag holds the significance (🔴 Key, 🟡 Relevant, ⚪ Background), 🔒 holds any privilege flag, and Sources holds file paths or Bates numbers. Next is Key events, limited to 🔴 entries, each with a "Theory tie" line on why it matters to the case theory. A Gaps section follows, then a marker-discipline legend explaining the bracketed markers, and finally a version record of the current and prior builds. For her assignment, Key events is the place to start, since each entry lists its sources.